While testing a streaming agent on Claude Opus 5.6, a developer may see the stream hold still for several seconds and then deliver a note about what Claude found and does next. Such a gap is ordinary timing for this kind of note. The note is a progress update, a thinking block written between tool calls whose text the Messages API fills in under the `thinking-display-updates-2026-08-18` beta.